**Blocking new Claude organizations and allowing email invites**

People whose email address is on a verified domain can be stopped from creating organizations, even personal accounts, with the admin setting "Restrict organization creation". Whether members may send email invitations is a separate switch, "Member invites". The Claude Compliance API shows both through `GET /v1/compliance/organizations/{organization_id}/settings`. Invitations appear as `member_invites_enabled`. The creation block appears as `organization_creation_blocked`, which can be true only while the parent organization has a verified domain. A key restricted to a single organization does not receive that entry.